An overnight summarization job written in Go that uses only regular Messages API features is an ordinary Claude Message Batch, meaning its requests are submitted together and run asynchronously. If the team later wants a beta capability in that job, the entry point in the Claude Go SDK changes. The ordinary version calls `client.Messages.Batches`, while the version with the beta calls `client.Beta.Messages.Batches` and uses the `Beta` twins of the batch types.

```go
batch, err := client.Messages.Batches.Get(ctx, id, anthropic.MessageBatchGetParams{})

betaBatch, err := client.Beta.Messages.Batches.Get(ctx, betaID, anthropic.BetaMessageBatchGetParams{})
```